**Auto-recharge and auto-reload changes in the Compliance API**

Turning prepaid usage credit auto-reload on or off is logged in the Claude Compliance API activity feed as `prepaid_extra_usage_auto_reload_enabled` or `prepaid_extra_usage_auto_reload_disabled`, and editing its settings is logged as `prepaid_extra_usage_auto_reload_settings_updated`. Auto-recharge for an API prepaid organization uses different names: a settings change is `prepaid_auto_recharge_updated`, and switching it off is `prepaid_auto_recharge_disabled`. Supplying these names to `GET /v1/compliance/activities` returns the matching entries.

```
GET /v1/compliance/activities?activity_types[]=prepaid_extra_usage_auto_reload_enabled&activity_types[]=prepaid_extra_usage_auto_reload_disabled
```